Charts are the first thing a data developer at a vinyl-record pricing site thinks of when she learns that Claude safety data can live in her company's Google Cloud account. She sketches a dashboard that would open each stored file and graph its contents.

The storage half of her plan matches customer-owned storage, part of Enterprise Frontier Safeguards (EFS), which is in beta on Claude Platform. With Google Cloud Storage, EFS keeps a workspace's Sealed Safety Data in a bucket in her company's own cloud account. The dashboard half has nothing to draw on, because her team can't read Sealed Safety Data even though the bucket is theirs.

She drops the dashboard and works through the three setup parts: check the Google Cloud organization policies, create and test the bucket, then use the bucket in a workspace.